**Q:** Won't I lock myself out if I pick nobody as key administrator? I'm creating an AWS KMS key for my Claude Platform on AWS workspace, and leaving that list unchecked feels risky.

**A:** Leave it empty and click **Next**. When you create a key for customer-managed encryption keys (CMEK) on Claude Platform on AWS, the **Define key administrative permissions** step needs no selections, because the key policy you paste in later in the wizard already gives your AWS account full admin control. This statement in the sample policy grants it:

```json
{
  "Sid": "AccountRootAdmin",
  "Effect": "Allow",
  "Principal": {
    "AWS": "arn:aws:iam::<AWS_ACCOUNT_ID>:root"
  },
  "Action": "kms:*",
  "Resource": "*"
}
```

Replace `<AWS_ACCOUNT_ID>` with the ID of the AWS account that hosts your organization.